To know whether a document store such as Box or Dropbox is connected in a given session, Claude has only one test under the Claude for Financial Advisors plugin: look for that store's tools. Finding a store's name in the plugin's list of examples settles nothing in either direction, because that list records which stores exist, not which a session can reach. Anthropic wrote this rule into `partials/connectors/storage-examples.md`, which tells Claude to "never report a store as connected or not connected because it appears here."